At quarter's end, Helen, a controller at a software firm, is asked why the AI line in the budget grew. She can see the total, but nobody can tell her which models the engineers are calling or how much each one accounts for. Without that breakdown she has nothing specific to propose.

Ramp Router, an AI router powered by Claude, claims in its Claude Marketplace listing to give teams "a clearer view of AI usage and spend." Under the heading "Understand AI spend," the listing says teams can see which models are being used and what that usage costs, so they can identify opportunities to optimize. If her firm's requests ran through Ramp Router, Helen could sit down with the engineering lead, look at the models in use alongside their cost, and discuss where spending might be trimmed.